LiteLLM's JWT authentication validates the Microsoft Entra ID tokens that Claude Desktop sends under gateway single sign-on. This setup requires a LiteLLM Enterprise license, a database, and a master key. Merge these settings into the LiteLLM `config.yaml`:

```yaml
environment_variables:
  JWT_PUBLIC_KEY_URL: https://login.microsoftonline.com/YOUR_TENANT_ID/discovery/v2.0/keys
  JWT_AUDIENCE: YOUR_CLIENT_ID
  JWT_ISSUER: https://login.microsoftonline.com/YOUR_TENANT_ID/v2.0

general_settings:
  enable_jwt_auth: true
  litellm_jwtauth:
    user_id_jwt_field: oid
    enforce_rbac: true
```

Replace `YOUR_TENANT_ID` with the Directory (tenant) ID and `YOUR_CLIENT_ID` with the Application (client) ID of the application registered in Entra ID.